`matter-workspace`, a skill in the regulatory-legal plugin of Anthropic's claude-for-legal repository, calls itself "the thin file-management layer" that keeps matters apart. Its intended users are multi-client practitioners in private practice, whether solo, at a small firm or at a large firm. Such practitioners work across many matters, and the skill's stated aim is that context from one matter must not leak into another.